**Get Compliance Settings and Update Compliance Settings**

Get Compliance Settings and Update Compliance Settings are a pair of endpoints in the Claude API beta reference that share one path. The `GET` version retrieves the organization's Compliance Settings, and the `POST` version updates them. Neither path contains a path parameter, so the HTTP method is what distinguishes reading from updating.

```
GET  /v1/organizations/compliance_settings
POST /v1/organizations/compliance_settings
```